One Model Context Protocol (MCP) tool call can serve the user, an MCP App view, programmatic code, and the model, and each may need different data. The fields `content` and `structuredContent` do not settle who receives what, since they express format and not destination. Separating audience from format in the result contract is the aim of the MCP Core Primitives Working Group's tool result audience item.